# Briefing for Administrators: Claude Code 2.1.101 and 2.1.108

This briefing collects changes in Anthropic's Claude Code that affect managed and enterprise deployments.

**Certificates.** Starting with 2.1.101, Claude Code trusts the operating system's CA (certificate authority) store by default. The purpose is to let enterprise TLS proxies work without extra setup. To use only the bundled CAs, set:

```bash
CLAUDE_CODE_CERT_STORE=bundled
```

**Managed hooks.** When the `allowManagedHooksOnly` setting is on, hooks that come from plugins force-enabled by managed settings do run. This behavior dates from 2.1.101.

**Tracing.** Beta tracing in 2.1.101 began honoring three variables: `OTEL_LOG_USER_PROMPTS`, `OTEL_LOG_TOOL_DETAILS` and `OTEL_LOG_TOOL_CONTENT`. Sensitive span attributes are no longer emitted unless they have been opted in.

**Cloud sessions.** In the same release, `/ultraplan` and other remote-session features stopped requiring web setup first, and they now create a default cloud environment automatically. Plan mode also hides its "Refine with Ultraplan" option when a user's org or auth setup can't reach Claude Code on the web, so the option's absence can reflect that setup.

**Prompt cache lifetime.** Release 2.1.108 introduced `ENABLE_PROMPT_CACHING_1H`, an opt-in to a prompt cache TTL (time to live) of 1 hour. It covers four routes, namely API key, Bedrock, Vertex and Foundry. Deployments that already set `ENABLE_PROMPT_CACHING_1H_BEDROCK` keep working, since that variable is deprecated but still honored. A companion variable from the same release, `FORCE_PROMPT_CACHING_5M`, forces the TTL to 5 minutes.